**Just created an empty namespace for the Claude Managed Agents sandbox chart. Enough, or does it need contents?**

An empty namespace isn't ready. Before you install `cma-sandboxes`, Anthropic's Helm chart that runs one pod per Managed Agents (beta) session, put three things in place there. Label the namespace for the Restricted Pod Security Standard. Create a Secret that contains both the environment ID and the environment key of your self-hosted environment. Then add the TLS certificate for the dispatcher, the component that polls the environment's work queue and starts the session pods. These come on top of the cluster-level requirements, such as the Agent Sandbox controller and gVisor nodes. The chart's install guide on GitHub has the steps.